The **Identity** page of a resource in the Azure portal is where you attach a managed identity for Claude API federation. Open the resource, go to **Identity**, and either turn on **System assigned** or attach a user-assigned identity. This applies to VMs, VM Scale Sets, App Service, Functions and Container Apps. Once the identity is attached, the platform exposes a local token endpoint where the workload requests its Microsoft Entra token.